**New Claude Tag admin here. When someone asks Claude for something in a Slack channel, which configured instructions is it reading? Do they follow it into DMs?**

In a channel, Claude Tag reads three sources of configured instructions. The first is the custom instructions of the channel's scope chain, concatenated from the **Slack** scope, the workspace and the channel itself. The second is the instructions of each bundle that applies there, a bundle being a set of access attached to Slack, a workspace or a channel. The third is the `CLAUDE.md` of any repository that Claude clones. A channel's instructions stay with that channel: Claude doesn't read them in another channel, and it doesn't read them in a DM.